# Worked example: testing a disabled telemetry destination on Google Cloud

An engineer whose organization uses Claude on Google Cloud (Anthropic managed) has a telemetry destination that is currently disabled. She wants to learn whether it accepts spans without enabling it first. The test endpoint allows this, since disabled destinations can be tested too.

She authenticates with a gcloud access token and sends an empty POST:

```bash
curl https://claude.googleapis.com/v1/projects/$ANTHROPIC_GOOGLE_CLOUD_PROJECT/locations/global/claudeOrganization/invoke/v1/organizations/telemetry_destinations/$DESTINATION_ID/test \
    -X POST \
    -H 'Content-Length: 0' \
    -H 'anthropic-version: 2026-10-21' \
    -H "Authorization: Bearer $(gcloud auth application-default print-access-token)"
```

The response reports a failure:

```json
{
  "result": {
    "type": "failure",
    "error": "TLS failure"
  },
  "type": "telemetry_destination_test"
}
```

The `error` string explains why the test span was not delivered. It would include an HTTP status code had the destination returned one, in the style of `HTTP error (status 403)`; `timeout` is another possible message. She recognizes the wording, because the string has the same form as the destination's `delivery_health.last_error`.

The message gives her the category and nothing deeper. TLS details are never part of `error`, and the same is true of network addresses, header values and the destination's response body.

Afterward the destination is exactly as it was. A test does not alter the configuration, `state` or `delivery_health`, so the destination is still disabled and this failure has not been written into `delivery_health`. A later successful test would not change those fields either.